An incident-ticketing tool turns analyst notes into tidy records through a tool call. Its developer, whose organization runs with customer-managed encryption keys (CMEK), is moving from `claude-mythos-5` to `claude-mythos-5-2` and wants a guarantee that every record has the right fields.

The usual advice for this migration is to replace forced `tool_choice` (`any` or `tool`), which Claude Mythos 5.2 rejects with a 400 error, with `auto` plus `strict: true` tools, or with JSON outputs. A CMEK organization can't take either route, because strict tool use and JSON outputs aren't available there for Claude Mythos 5.2.

What remains is a three-part pattern for the Messages API request. Keep `tool_choice` at `auto`. Write an explicit instruction that tells the model to call the ticket tool. Then check the tool input in the application's own code before saving the record, since the platform isn't enforcing the schema.